Signing out of Claude for M365 to switch connections deletes Outlook conversations, including any that an administrator just recovered by restoring the earlier store on Windows. Users in a third-party platform deployment without a Claude account sign-in may be tempted to do this when restored chats fail to appear. Such chats can be missing because the add-in shows them only while it uses the same connection they were saved under, for instance an earlier gateway URL.